**Turning "it parses" into a number**

Oluwaseun, a teaching assistant, evaluates a Claude API prompt that generates small code samples for exercises. His spreadsheet says "ok" or "broken" beside each sample, and he can't average words into a score.

Code-based grading, as taught in Claude Academy's Building with the Claude API course, uses syntax validators that return numbers. Each validator is a small Python function that strips surrounding whitespace with `text.strip()` and tries to parse the result as its format. Successful parsing earns a perfect score of 10. A parsing error means the syntax is invalid, and the validator returns 0. There are no scores in between.

```python
import json

def validate_json(text):
    try:
        json.loads(text.strip())
        return 10
    except json.JSONDecodeError:
        return 0
```

The Python and regex validators have the same shape, using `ast.parse` with `SyntaxError` and `re.compile` with `re.error`.